Web settings such as `allowed_domains`, which restrict `web_fetch` and `web_search` in the Claude Managed Agents agent toolset, do not carry over to tools from an MCP (Model Context Protocol) server, and neither does a `type` field. For an individual MCP tool you can state just three things: which tool it is, using the bare name that the server reports, whether it is on, and which permission policy applies. These are `name`, `enabled` and `permission_policy`, the only fields of an entry in an `mcp_toolset`'s `configs`.